Consultant Elise ships one integration to clients who reach Claude in different ways. She had planned four separate file retrieval routines and wants to know how much they can share.

Download File in the beta Files API keeps a common core. On all four platforms the GET URL ends in `/v1/files/{file_id}/content`, and the example requests send `anthropic-version: 2026-10-21`. Only the base URL and authentication change:

- Claude API: `https://api.anthropic.com`, with `Authorization: Bearer` and the API key.
- Claude Platform on AWS: `https://aws-external-anthropic.$AWS_REGION.api.aws`, with SigV4 signing plus `x-amz-security-token` and `anthropic-workspace-id` headers.
- Google Cloud (Anthropic managed): `https://claude.googleapis.com/v1/projects/$ANTHROPIC_GOOGLE_CLOUD_PROJECT/locations/global/workspaces/$ANTHROPIC_GOOGLE_CLOUD_WORKSPACE_ID/invoke`, with a gcloud access token as bearer.
- Microsoft Foundry: `https://$ANTHROPIC_FOUNDRY_RESOURCE.services.ai.azure.com/anthropic`, with an `api-key` header.

Elise can write one routine and make the base URL and credentials configurable per client.